# Worked example: overflowing the context window of Claude Sonnet 5.5

The context window is the amount of text, measured in tokens, that a model can handle in one request. This example exceeds it on purpose with Claude Sonnet 5.5 and the Anthropic Python SDK, to show what the failure looks like.

**Step 1: build an oversized prompt and send it.** A short sentence is repeated 300,000 times. The thinking setting is valid: adaptive thinking lets the model decide how much to reason.

```python
import anthropic

client = anthropic.Anthropic()

try:
    long_content = "Please analyze this text. " + "This is sample text. " * 300000
    client.messages.create(
        model="claude-sonnet-5-5",
        max_tokens=20000,
        thinking={"type": "adaptive"},
        messages=[{"role": "user", "content": long_content}],
    )
except Exception as e:
    print(f"\nError from exceeding context window: {e}")
```

**Step 2: read the output.** No message comes back. `client.messages.create(...)` raises, the `except` clause catches the exception, and a Claude Cookbook run of this code printed:

```
Error from exceeding context window: Error code: 400 - {'type': 'error', 'error': {'type': 'invalid_request_error', 'message': 'prompt is too long: 1800065 tokens > 1000000 maximum'}, 'request_id': 'req_011Cfdh4XWok6x352LDwYdg6'}
```

**Step 3: interpret each part.** The code is 400, and the nested error object gives the `type`, `invalid_request_error`, along with a readable `message`. A `request_id` closes the line. The two numbers in the message are the prompt's size, 1,800,065 tokens, and the maximum prompt length for Claude Sonnet 5.5, which is 1,000,000 tokens.

The same `try` / `except Exception as e` pattern also catches a rejected thinking configuration, and its printout has the same layout. Before sending a large prompt, `client.messages.count_tokens(model="claude-sonnet-5-5", messages=messages)` reports its size in `input_tokens`.